# Questions and answers: effort levels for Claude in a Swift app

These answers cover Claude for Foundation Models, the beta Swift package that exposes Claude through Apple's Foundation Models framework on iOS 27, macOS 27, visionOS 27 and watchOS 27 (all in beta).

**How do I use one effort level for all requests?**
Pass `fixedEffort:` when creating the `ClaudeLanguageModel`. The pinned level takes precedence over the framework's per-request reasoning hints. Here `auth` stands for the app's credential:

```swift
ClaudeLanguageModel(name: .opus5_5, auth: auth, fixedEffort: .xhigh)
```

**Can a single request go above high?**
Yes. The framework's named reasoning levels end at high, so give that request a custom reasoning level that names the Claude effort: `.custom("xhigh")` or `.custom("max")`. The name maps directly to the Claude level.

**What if the app sends no effort?**
The Claude API applies the model's default level. That default isn't the same for every model.

**Does every model take all five levels?**
No. The levels are `low`, `medium`, `high`, `xhigh` and `max`, and each `ClaudeModel` value lists the ones its model accepts. Some models take no effort setting at all. The level you pin must be among the accepted ones.

**Why does the package track this per model?**
A request field that the model rejects causes a hard error. The package therefore reads the declared capabilities (effort levels, sampling parameters, adaptive thinking, structured output and image input) to decide which fields to send.

**Does every task need Claude?**
Apple's on-device model is fast, private and available offline, but it is sized for lightweight work. Move to Claude for frontier reasoning, larger context, or server-side tools such as web search and code execution. Both models run through `LanguageModelSession`, so changing the `model:` argument switches between them.